**Q: Is there a knob for how much work Claude puts into each call on a managed agent? I've seen it written as a string in one place and an object in another.**

That knob is `effort`, an optional field of the `model` configuration object in Create Agent (`POST /v1/agents`, Managed Agents beta of the Claude API). It sets how hard Claude works on each inference call. Both spellings you saw are valid: a bare level string, or an object whose `type` names the level.

```json
{"name": "Planner", "model": {"id": "claude-opus-5-5", "effort": "high"}}
```

```json
{"name": "Planner", "model": {"id": "claude-opus-5-5", "effort": {"type": "high"}}}
```

Because `effort` sits inside the object, `model` has to be passed in object form with an `id`, not as a plain model string.